**Who answers first about version control**

A person's plugin in Claude Code only gets the folders and diffs that the organization's tiers, the built-ins and the engine left unanswered; an `unknown` from them on a diff is final too. The Git status block therefore cannot be removed by such a plugin, and supporting a system beside or inside Git takes an organization's plugin. One effect remains: claiming the folder where a session starts removes the shell tools' commit and pull-request steps all session long, though Git's safety cautions persist everywhere. The sec-default mod sets this order on `vcs.detect` and `vcs.diff`.